Why would a Claude API response lack a `thinking` content block even though thinking is on? The model is allowed to skip it. Thinking exists to help with very hard tasks, and a simple request may not need any. On Claude Sonnet 4.6 (`claude-sonnet-4-6`), for instance, a request that turns this mode on can come back with only `text` blocks, while a hard design problem may come back with `thinking` blocks ahead of the text. The mode in which the model makes this call, along with the call on depth, is adaptive thinking: `thinking: {"type": "adaptive"}`.